Someone who has just written or edited a rule and wonders whether Claude Code must be restarted can skip that step: the very next tool use picks up the rule. This is how rules behave in Anthropic's hookify plugin, which stores them as `.claude/hookify.{name}.local.md` files. Testing straight after creation is what the `/hookify` command file recommends, and its example workflow closes with "Created hookify rule. It's active immediately - try triggering it!"